After correcting a wrong label on his Cloud Storage bucket, an IT manager named Luis sees no change: the US region still reports `failed` for Claude on Google Cloud's Agent Platform. He starts planning a brand-new bucket.

A new bucket isn't needed. In the Claude API's Google-managed data controls, which hold a user profile's encryption key and storage bucket settings per region, a customer-owned storage status of `failed` means the region stopped retrying verification before the bucket passed. To restart verification, send the region a bucket again by updating the controls. It can be the same bucket, so Luis's corrected bucket can simply be sent once more.

The region's status can then be followed with `GET /v1/user_profiles/{user_profile_id}/providers/google/data_controls`. That endpoint is in beta and requires `google-managed-data-controls-2026-09-01` in the `anthropic-beta` header. `pending` means the region is verifying the bucket, and `active` means it passed.